**Q: Where does an agent's shell command physically execute in self-hosted Claude Managed Agents? Inside the server process, under the server's network rules?**

It executes in a sandbox, run by a worker. As the operator you run three components: the server, the server's database, and the sandboxes. Workers are programs that take work from the server and carry out the agent's shell and file tools inside those sandboxes.

That split matters for networking. The server connects only to a fixed set of destination types, such as its inference provider (the service that answers model calls) and its database, but that list covers the server alone. A worker gets whatever network access you allow the container, VM, or other sandbox that it runs in.